# Briefing: Telemetry Destinations on Claude Platform on AWS

**Subject.** The Anthropic Terraform provider manages OpenTelemetry destinations through the `anthropic_telemetry_destination` resource. Each destination belongs to an organization and combines an OTLP/HTTP endpoint, the request headers that go with every delivery, what the exported spans contain, and the workspaces that it covers. Spans from a workspace are delivered to every enabled destination that covers that workspace. The `workspaces` argument sets the coverage, and three points about it are specific to Claude Platform on AWS.

**Reach across Regions.** The `all` option covers every current and future workspace, and `exclude` covers the same set minus the workspaces listed. On Claude Platform on AWS, the two options apply to every Region. They are also the way past the cap of 100 listed workspaces per configuration: to cover more than that, use `all`, or use `exclude` and name the workspaces to leave out. The workspace ID below is a placeholder.

```terraform
workspaces = { exclude = { workspace_ids = ["wrkspc_..."] } }
```

**Permission to read the list.** Terraform needs the `ListAccountTelemetryDestinationWorkspaces` action to read a destination's workspace list. When the action is missing, Terraform issues a warning and does not see changes to the list.

**Limited view.** Terraform sees only the workspaces of your own account and Region, although the list may hold others. Two kinds of apply can remove those other workspaces from the list: one that replaces the destination, and one that switches between `all`, `include` and `exclude`. The plan does not show such a removal, so reviewing plan output will not reveal it in advance.